**Code review: launching Claude Code from a CI script**

The pull request added a CI step that calls Claude Code. Task-specific arguments are left out here so that only the startup flags show.

Submitted:

```bash
claude
```

Suggested:

```bash
claude --bare --add-dir ./ci-skills
```

**Comment 1: add `--bare`.** This flag enables bare mode, which is the recommended way to run Claude Code for CI and scripted calls. In bare mode Claude Code starts without your hooks, skills, custom commands, subagents, MCP servers, auto memory or CLAUDE.md.

**Comment 2: understand what the list removes.** Claude handles each task through the agentic loop: gather context, take action, verify results, repeat. Most extension points, including hooks, skills and MCP, plug into specific phases of that loop. If the job was written on the assumption that one of your hooks or MCP servers takes part, that assumption no longer holds under `--bare`.

**Comment 3: keep the skills the job needs.** Bare mode has one exception, which is skills in a directory passed with `--add-dir`. The suggested line passes `./ci-skills`, the folder where this project keeps the skills for the job.

**Comment 4: do not count on remembered preferences.** The author asked whether corrections made in earlier sessions carry over. Those corrections feed auto memory, the notes Claude writes for itself about your corrections and preferences. The notes usually live per git repository under `~/.claude/projects/` and are shared across worktrees. You write CLAUDE.md and Claude writes auto memory, and a bare-mode run starts without either one.